"Edit the avatar, don't regenerate it" is a reference rule in the QuickDesign skill, which ships in the quickdesign plugin of the GitHub repository anthropics/claude-plugins-community. It lives in `references/avatar-edit-not-regenerate.md`. The rule applies when a user supplies an avatar, meaning a selfie, lifestyle photo or portrait, and the setting doesn't change. In that case it tells Claude to prompt the image-edit model to modify the supplied image instead of composing a fresh frame.